The Creative Value Lens lesson, part of Claude Academy's AI Fluency for Creative Work course, lists among its goals helping creators better answer the authenticity question: "if AI touched it, is it still mine?" The lesson introduces a tool that names three kinds of creative value, and it describes authenticity as having two parts, the decisions in the work itself and what the audience perceives.